**Letting the proxy act as itself on AWS or Google Cloud**

Diego, a cloud engineer at a food-delivery startup, wants Claude to answer Slack questions by calling AWS services. His first plan was to create a long-lived access key and store it somewhere, which gives him one more key to rotate.

His Claude Tag sessions run in a self-hosted environment behind a self-hosted Agent Proxy, which adds credentials to outbound requests. On AWS or Google Cloud, that proxy can sign requests or get tokens as its own cloud identity, so Diego can use that identity as the credential source.

The proxy doesn't send the identity's credentials to Anthropic, with two exceptions. A service may repeat a token in a response to the session, or a call that uses the identity may return credentials in its response. What the session reads can reach Anthropic, such as in its transcript, so Diego reviews which calls return credentials.